**Briefing: "Build AI agents using Claude in Microsoft Foundry"**

"Build AI agents using Claude in Microsoft Foundry" is a session of Code with Claude, listed on claude.com at https://claude.com/code-with-claude/session/ldn-build-ai-agents-using-claude-in-microsoft-foundry. Its format is a hands-on workshop, which means that the participants carry out the technical work themselves.

**What participants do.** Anthropic's listing describes three tasks. Participants provision Claude, Anthropic's AI model, in Microsoft Foundry. They connect it to a real MCP (Model Context Protocol) server, and the tool used for that connection is Claude Code, Anthropic's coding tool. They also build a working agent.

**What participants take away.** Two things are promised to those who attend, in the listing's words: "You'll leave with running code and a cupcake to prove it." The running code is the technical result of the workshop.

**How to see it.** A "Watch recording" option appears on the session's claude.com page, so a recording of the workshop is offered there alongside the description of its tasks.